Scopes on the Claude Enterprise Plugins API follow the HTTP method of the endpoint. An Enterprise Admin API key with `read:plugins` is accepted by `GET` endpoints, such as `GET /v1/organizations/plugins`. A key with `write:plugins` is accepted by `POST` and `DELETE` endpoints, such as `DELETE /v1/organizations/plugins/{plugin_id}`. The mapping is not exclusive: certain endpoints accept additional scopes, and two scopes besides these also permit reads.